**Q: I run IT for a company where a lot of developers use Claude Code, and they all seem to pick different effort levels. I assumed that's purely a personal choice that admins can't control. Is that still true?**

No, not since late 2026. On Dec 8, 2026, Anthropic's Claude changelog announced that admins can lock the effort level for everyone in their organization in Claude Code. The control lives in managed settings, where an admin names the level that the organization should use. The lock covers one effort level for the whole organization, so every Claude Code user there works at the single level that the admins choose. Anthropic filed the changelog entry under its "IT and admins" department, with the title "Admins can now lock effort level in Claude Code."